A technical writer learns best by imitation and wants a finished Model Context Protocol (MCP) proposal to model her own draft on, along with the official instructions for submitting it.

SEP-1850, the MCP process proposal created 2025-11-20, supplies both. Its reference implementation is pull request #1850, which put the canonical instructions for SEPs (MCP's proposals) in two places. `docs/community/sep-guidelines.mdx` holds the contributor-facing instructions, and `seps/README.md` is the concise reference for formatting, naming, sponsor responsibilities and acceptance criteria. Both must reflect the workflow and be kept in sync. The SEP-1850 document also serves as an example of the new format.

She reads the contributor guidelines first, checks naming against the README, and keeps SEP-1850 open as a model. Since that SEP is Final and preserved as a historical record, changes made after finalization don't show up in it.